meet.modelcontextprotocol.io is the site where the Skills Over MCP Working Group publishes its meetings. The group belongs to the Model Context Protocol (MCP) community and works on how agent skills, meaning structured instructions for agent workflows, are discovered, distributed and consumed through MCP. Agendas for its meetings are posted in advance, in keeping with MCP meeting policy.